Domain specificity and customization are the two embeddings provider factors that bear most directly on specialized text in a Claude Platform application. Domain specificity concerns the training data: a larger dataset, or one more specific to the field, generally yields better in-domain embeddings (numerical representations of text from that field). Customization concerns what can be changed afterward: continued training on private data, or specializing a model for a very specific domain, can improve performance on unique vocabularies. Both effects are tendencies, stated as "generally" and "can" and not as guarantees.